# Design note: post-processing tool results in the TypeScript Agent SDK

**Context.** Our application uses the TypeScript Claude Agent SDK and needs to act on tool results. `PostToolUse` fires after a tool call succeeds. Its callback shapes the operation through `hookSpecificOutput`, an object whose fields vary by event. SDK callbacks share their JSON output format with Claude Code shell command hooks, so the field names carry over.

**Three fields, three purposes.**

- `additionalContext` appends information to the tool result.
- `updatedToolOutput` replaces the output before Claude sees it. It covers built-in and MCP tools, in Python as well as TypeScript. We prefer it over the older `updatedMCPToolOutput`, which is limited to MCP tools.
- `classifierContext` is a short note about the call's result, addressed to the auto mode permission classifier.

```typescript
const annotate: HookCallback = async (input, toolUseID, { signal }) => {
  return {
    hookSpecificOutput: {
      hookEventName: "PostToolUse",
      additionalContext: noteFor(toolUseID)
    }
  };
};
```

**Linking before and after.** `noteFor` is our own helper. It looks up state that a `PreToolUse` hook stored under the tool use ID. That second argument correlates the two events for the same call. Its type is `string | undefined`, so the helper must handle a missing value.

**Constraints on `classifierContext`.** The field is specific to the TypeScript SDK and requires v0.3.236 or later. It has a length cap and a synchronous-only rule. It also carries weight: the callback runs in the application's own process, so the classifier may treat a user statement relayed in the note as user intent.

**Decision.** Notes meant for Claude go in `additionalContext`, and rewrites go in `updatedToolOutput`. A `classifierContext` note repeats a user statement only when the user really made it.